**Briefing: quality controls in the vsql-extension-builder skill**

*Subject.* `vsql-extension-builder` is the extension-building skill in VillageSQL Skills, a Claude marketplace plugin for VillageSQL (MySQL with extensions). The claims below are those of the plugin's listing.

*Ownership.* Work is divided among five specialized personas: Product Strategist, Architect, Team Lead, CTO and End-User. Each persona owns distinct phases of the workflow, and strict quality gates apply.

*What must be passed before delivery.* The listing names four hurdles for every extension. They are feasibility analysis, incremental implementation with parallel code review, a CTO quality audit, and live user acceptance testing.

*Review and audit.* Three code-review agents run in parallel, and they are called Reuse, Quality and Efficiency. A CTO critic checklist audit is also part of the workflow.

*Build and test.* The workflow generates the scaffold from GitHub templates, takes care of CMake build configuration and executes tests automatically.

*Records.* Every phase leaves tracked artifacts behind so that nothing is lost between one step and the next. The kinds listed are architecture docs, limitation logs, acceptance criteria and test output.

*API currency.* VEF stands for VillageSQL Extension Framework. The skill does not depend on hardcoded references for the VEF API. It discovers the current API dynamically from live SDK headers, with the aim of staying compatible across SDK updates.